HIPAA readiness on the Claude API is the arrangement under which an organization with a signed Business Associate Agreement (BAA) can process protected health information (PHI) through supported API features. Its coverage does not extend to Anthropic's consumer products, which are the Claude Free, Pro, Max, and Ultra plans. Claude Code is excluded from HIPAA readiness as well. A BAA signed for API access therefore leaves both the consumer plans and Claude Code outside its scope.